Each time traffic grows and a fresh Claude apps gateway instance starts, Aiko sees its attempts to reach Postgres time out. As the on-call engineer, she has been restarting new instances by hand until one connects.

The gateway has a setting for exactly this symptom: `connect_timeout_seconds` in the `store` block of `gateway.yaml`. It controls how many seconds the gateway waits when opening a Postgres connection. The default is `5`, and the value must be a whole number from `1` to `60`. Raising it is the recommended step when connection attempts time out as a new instance starts. The field requires Claude Code v2.1.274 or later on the gateway server, so Aiko confirms that version first and then sets:

```yaml
store:
  postgres_url: ${GATEWAY_POSTGRES_URL}
  connect_timeout_seconds: 15
```

The gateway reads `gateway.yaml` once, at startup, so the change applies to instances started afterward.